Symbolic links inside a project's folder are left out of a Claude Desktop on third-party (3P) export, the zip file that carries a user's data to a new device. If the export's last screen lists other items and a project's folder has such links, the user handles them by hand. They find the files that the links point to and copy those files onto the new device themselves.